A release engineer wants a machine identity for each build pipeline in his company's Claude Console organization. His first draft names every one of them "Deploy Bot", with capitals and a space.

That name won't do for a service account, the Admin API's non-human organization member for CI jobs and backend services. Its `name` is a slug made of lowercase letters, digits, and hyphens, and it must be unique in the organization. Each pipeline therefore needs its own slug, and readable text can go in `description`. In the Python SDK (`anthropic>=1.1.0`):

```python
TEAM = "mobile-2"
service_account = client.beta.organization.service_accounts.create(
    name=f"ci-{TEAM}",
    description="Deploy Bot for the mobile team",
)
```

The resulting name, `ci-mobile-2`, follows the rules. The client must authenticate with an `org:admin` OAuth token, since service account endpoints reject an Admin API key.